**Q: I was told the AI Governance Legal plugin only checks our AI policy on a weekly schedule, so I'd have to wait if someone proposes a new practice midweek. True?**

That is mistaken, because the weekly check is one of two modes. The `policy-monitor` skill in the AI Governance Legal plugin for Claude keeps the AI policy current with practice. Its first mode is a weekly sweep of saved AI impact assessments (AIAs), triage results and vendor reviews, looking for policy drift. Its second mode is a direct query about a proposed new AI practice. When a colleague proposes something midweek, you can put it to `policy-monitor` as a direct query.